**No SDK in our stack, only curl and the CLI. How do we start a managed agent run and watch it?**

Two operations replace your agent loop in Claude Managed Agents, which is in beta under the header `managed-agents-2026-04-01`.

The first creates a session: `POST /v1/sessions` with curl, or `ant beta:sessions create` with the `ant` CLI. The second streams that session's events: `GET /v1/sessions/{session_id}/events/stream`, or `ant beta:sessions:events stream`. Should you adopt the Python SDK later, the same pair is `client.beta.sessions.create()` and `client.beta.sessions.events.stream()`.

The session stores the conversation history server-side and emits `session.status_idle` when the agent has nothing more to do. Run a test session first, and point production traffic at the migrated flow only after that.